# Runbook: Changing a Deployment's Opening Message and Its Environment

**Scope.** Claude Managed Agents (beta) resources kept in a repo and synced with `ant apply`, from Anthropic's `ant` CLI, version 2.18.0 or later.

**1. Edit the right part of the deployment file.** In `deployments/nightly.md`, the Markdown body is the message that starts each run. The frontmatter is the deployment create body (excerpt below) and can point to other resources by relative path.

```markdown
---
agent: ../agents/summarizer.md
environment_id: ../environments/cloud.yaml
---

Write tonight's summary and keep it under one page.
```

**2. Edit the environment if needed.** `environments/cloud.yaml` holds the environment create body:

```yaml
name: summarizer-env
config: {type: cloud, networking: {type: limited, allow_package_managers: true}}
```

**3. Preview.** A dry run in verbose mode lists every field of the plan and leaves all resources untouched.

```sh
ant apply --dry-run -v deployments/nightly.md environments/cloud.yaml
```

**4. Apply.**

```sh
ant apply deployments/nightly.md environments/cloud.yaml
```

The plan appears again, followed by a (y)es / (n)o / (d)etails question. Resources that differ are created or updated. The question needs a terminal. Without one, `ant apply` prints the plan and exits unless `--yes` is given, and a coding agent adds that flag only after its user approves the plan.

**5. Commit.** Include `claude-lock.json`, where `ant apply` records the ID of each resource.

**6. Later syncs.** Once the lock file tracks these paths, `ant apply` with no arguments reconciles all of them.